Computer use on Claude Opus 5.6 (`claude-opus-5-6`) is declared through a toolset named `computer_toolset_20260801`. A Messages API request that declares an earlier version of the tool can return a 400 error, whichever model it was written for. Renaming the declaration isn't the whole job for code coming from Claude Opus 5, 4.8, 4.7, 4.6, 4.5 or 4.1, or from Claude Sonnet 5, because the toolset also changes the agent loop.